A developer building a trip-planning assistant notices that last month's test conversations are still stored. He had assumed that a conversation disappeared once the agent finished an itinerary.

That is expected behavior in Claude Managed Agents (beta). A session is a stateful resource, and its transcript persists until you delete it. Finishing a task does not remove anything, so clearing out old test transcripts is a step that his own code or team has to take.

Managed Agents is also not eligible for zero data retention (ZDR). There is one exception: self-hosted Managed Agents under Legacy ZDR. Outside that case, the developer should plan on transcripts being kept until deletion. When a session is deleted, it emits a `session.deleted` event, any active event stream ends, and no further events follow.